`BedrockMantleBackend` is the Java SDK class that connects an `AnthropicClient` to Claude in Amazon Bedrock, the Messages API served on the `bedrock-mantle` endpoint. It lives in `com.anthropic.bedrock.backends`. Its `fromEnv()` method reads the environment, and the result goes into the builder's `backend()` call. Requests then use `client.messages().create()` with a Bedrock model ID, here Claude Opus 5.5.

```java
import com.anthropic.bedrock.backends.BedrockMantleBackend;
import com.anthropic.client.AnthropicClient;
import com.anthropic.client.okhttp.AnthropicOkHttpClient;
import com.anthropic.models.messages.Message;
import com.anthropic.models.messages.MessageCreateParams;

void main() {
    AnthropicClient client = AnthropicOkHttpClient.builder()
        .backend(BedrockMantleBackend.fromEnv())
        .build();

    Message message = client.messages().create(
        MessageCreateParams.builder()
            .model("anthropic.claude-opus-5-5")
            .maxTokens(1024)
            .addUserMessage("Hello, Claude")
            .build()
    );
}
```